**When request bodies reach Anthropic and when they don't**

For an allowed request from a Claude Code session to an internal or external service, bodies today move straight between your proxy and that host. Relayed GitHub traffic is the exception, since it passes through Anthropic. A host that belongs to Anthropic is a separate case: Anthropic, or the provider serving the site, gets the request with its body. This describes how the self-hosted Agent Proxy forwards requests from your network.